**What "Action failed:" means in the email-agent demo**

A result of `{ success: false, message: "Action failed: <error>" }` in the email-agent demo (anthropics/claude-agent-sdk-demos, Actions Specification v2) shows that an action's handler function threw an exception. The caller receives this result object rather than the exception, so checking `success` is how it detects the problem. The same text is sent to `context.log` with `"error"` as the second argument, and the execution log file gets an entry whose `error` field holds the message. This conversion is done by the catch block in the TypeScript method `ActionsManager.executeAction()`.